**Downscaling images at ingestion**

Downscaling at ingestion reduces an image before the first Claude API request that includes it, so that keeping every image in the history stays affordable. It ranks first among the ways to manage images on preserved-thinking models such as Claude Fable 5.2 and Opus 5.5, where `thinking` blocks remain valid only if earlier messages are unchanged. It is the only one of those options that loses nothing: all images remain in the conversation and no sent message is edited.